**Q: Authorization codes are single-use, so any failed Linked billing exchange means starting the approval over. Right?**

Not every failure does. In Linked billing (beta), the recovery depends on how the POST to `https://auth.claude.com/v1/oauth/token` failed.

If the exchange timed out, send the same code once more. Codes expire after 5 minutes, so do it promptly.

If it returned `invalid_grant`, one of four things happened: the redirect URI was wrong, the PKCE code verifier (the random secret proving that your back end started the approval) was wrong, the code expired, or the code was already used. A wrong redirect URI or verifier uses up the code, so correcting the value and resending won't help. The customer has to approve again.